The **Where it applies** list of a Claude Tag bundle offers one way to keep a credential out of other Slack channels from the start: put the credential in a bundle whose list holds only the intended channel. The channel's page offers another. Under **Claude's access**, click **Add** and select **Connector**; on the dialog's **Connectors** tab, select the service under **Connect new** and click **Continue**. The credential entered in the connect form is added to that channel only.